A wedding photographer's gallery site was built by an outside studio, which also holds the keys to the domain's DNS. A freelancer adding Claude-account login wants to know whether the site's address is fit for launch.

Before publishing an OAuth app for Sign in with Claude, a beta service, check three things about its homepage. It must be set, either in the **Prove your domain** step of the checklist on the app's page in the Claude Console or on the **Appearance** tab. It must be on a domain of your own, since a hosting service's shared domain doesn't qualify. And you must be able to change that domain's DNS records, unless your organization has already proven the domain. If the gallery's domain isn't proven yet, the third check is the open one, and the freelancer needs DNS access from the studio.